# Design note: security review and hardening for Claude Cowork on Claude Enterprise

**Scope.** This note covers the security work for deploying Claude Cowork, the Claude product that carries out multi-step tasks on a user's behalf.

**Review materials and timing.** Two inputs make up the review packet: the Anthropic Trust Center and the "Use Claude Cowork safely" article. The review can proceed alongside the rest of the technical setup (Phase 1 of the rollout).

**Records of activity.** Claude's audit logs record the events listed in the "Access audit logs" article, and Claude Cowork activity is not on that list. Transcripts of Cowork sessions come from the Compliance API.

**Hardening controls.** Three controls harden the deployment, and each is configured in a different place:

| Control | Where it is configured |
|---|---|
| Network egress allowlists | Admin console, the organization's Capabilities settings |
| Desktop extension allowlists | Admin console, the organization's Connectors settings |
| Mount controls | The organization's MDM (mobile device management) tool |

**What the Cowork switch does not cover.** Reviewers should not assume that turning Claude Cowork off ends all code execution and file work. The unified Claude experience, which combines Chat and Cowork on Enterprise plans, is governed by its own switch, `Chat and Cowork unified`. Even with Cowork off, a chat can have Claude run code and work with files when `Chat and Cowork unified`, `Chat` and `Cloud code execution and file creation` are all on. Organizations with zero data retention, the HIPAA-ready configuration or customer-managed encryption keys can't yet use the unified experience.